**Q: I just came across n8n in the Claude marketplace. What does adding it actually let me do?**

The n8n listing in the Claude marketplace, at claude.com/marketplace/plugins/n8n, sums itself up as "Access and run your n8n workflows". According to the listing, you can talk to your own n8n instance directly from Claude. It names two kinds of work. One is creating and testing automations. The other is searching and managing resources, and the examples it gives are workflows, data tables and projects. The listing page has an "Add to Claude" link and a list of the tools the plugin provides, among them `execute_workflow`, `test_workflow` and `search_projects`.